**Auditing addresses before the server's first boot**

A ferry operator's timetable assistant runs on self-hosted Claude Managed Agents 0.16.0, with addresses typed in long ago by a contractor. The new engineer wants to find the ones that would keep 0.20.0 from starting.

Two patterns matter.

The first, a change from 0.17.0, is `http://` in an `issuer_url` (the identity provider's address) or in a secret manager address, including variables such as `AWS_ENDPOINT_URL`. Both must move to `https://`.

The second, a change from 0.16.0, is an `@` after the host, and the fix depends on where it appears:

- In the server's `ANTHROPIC_BASE_URL`, AWS endpoint, or credential profile's `base_url`, write it as `%40`.
- In an `issuer_url`, get an address without an `@` from the identity provider.

Coming from 0.16.0, the engineer checks for both patterns.